**Sorting Claude spend by discounted cost, list price, or date**

A report of the most expensive workspaces can be ranked three ways: by cost after discounts and before credits, by cost at list prices, or by time bucket for a time series. These correspond to `order_by` values of `amount` (used when none is given), `list_amount`, and `time`. Filters, grouping dimensions, and time buckets carry over unchanged from the token usage endpoint, `/v1/organizations/analytics/usage`. The endpoint that provides this is `GET /v1/organizations/analytics/cost` in Claude Platform's beta Usage and Cost Analytics API.